Ticket sales for a music festival open next month, and the developer of its fan-questions bot expects traffic far above anything seen in testing. The worry is how many requests the Claude API will allow.

That depends on rate limits, which vary by usage tier and affect how many requests you can make. There are three standard tiers. Start has entry-level limits for getting started. Build has increased limits for growing applications. Scale has the highest standard limits and is meant for production workloads.

The developer should check which tier the account is on and compare that tier's limits with the expected peak. If the rush would exceed even the Scale tier, no higher standard tier exists, and the route is to contact Anthropic's sales team at https://claude.com/contact-sales. Standard usage tiers all pay the published model prices.